A postdoc named Hana is analyzing gene expression results with Claude. Whenever a gene looks interesting, she opens a research database in another window, runs a search, and pastes what she finds back into the chat. She would like Claude to look things up directly.

Connectors give Claude access to research databases. Hana can browse a variety of tools from trusted partners, which are built for Model Context Protocol (MCP), an open standard. She can also add custom connectors.

One limit affects her setup: some connectors are only available using Claude for Desktop, so a connector she wants may require working there. Connecting a database is optional for genomic analysis. The required part is her uploaded CSV or TSV data.